**Reading the compiler output: getting a Claude streaming class to build in Java**

A developer pastes a streaming snippet for the Claude Messages API into a new class that uses the Anthropic Java SDK, and `javac` reports several "cannot find symbol" errors. Most of them are missing imports, because the streaming types are spread over three packages:

| Unresolved name | Package to import it from |
|---|---|
| `StreamResponse` | `com.anthropic.core.http` |
| `MessageAccumulator` | `com.anthropic.helpers` |
| `Message` | `com.anthropic.models.messages` |
| `RawMessageStreamEvent` | `com.anthropic.models.messages` |

The next unresolved name is `params`. The method `client.messages().createStreaming(params)` expects a `MessageCreateParams`, which its builder produces:

```java
MessageCreateParams params = MessageCreateParams.builder()
    .model("claude-opus-5-6")
    .maxTokens(64000L)
    .addUserMessage("Write a haiku")
    .build();
```

One error remains, on the last line, where `accumulator` is unknown. A `MessageAccumulator` is the helper that assembles stream events into the final `Message`, and the developer had created it inside the try-with-resources block, so the variable ended with the block. Its declaration belongs above the `try`, where it is still in scope after the stream has been consumed:

```java
MessageAccumulator accumulator = MessageAccumulator.create();
try (StreamResponse<RawMessageStreamEvent> streamResponse = client.messages().createStreaming(params)) {
    streamResponse.stream()
        .peek(accumulator::accumulate)
        .flatMap(event -> event.contentBlockDelta().stream())
        .flatMap(deltaEvent -> deltaEvent.delta().text().stream())
        .forEach(textDelta -> System.out.print(textDelta.text()));
}
Message message = accumulator.message();
```

Each element of `streamResponse.stream()` is a `RawMessageStreamEvent`. The first `flatMap` keeps the content block delta events, the second keeps the deltas that hold text, and `text()` on what is left gives the string to print. A clean build does not cover one runtime condition: `accumulator.message()` throws unless the stream was read to its end.